**Quick setup of the commercial-legal plugin**

Quick setup is the shorter of two options offered by the cold-start-interview skill in Anthropic's commercial-legal plugin (claude-for-legal repository). The skill's preamble puts it at 2 minutes. It captures the user's role, practice setting, jurisdiction and playbook side, meaning sales or purchasing. For playbook positions, escalation thresholds, the LoL (limitation of liability) cap, indemnity direction and house style, it supplies working defaults rather than the team's own answers.